**Mix-up attack**

A mix-up attack, described in RFC 9207 Section 1, can target a Model Context Protocol (MCP) client that interacts with more than one authorization server. The attacker controls one of those servers and tries to make the client send it an authorization code or token that a different, honest authorization server issued. In version 2026-07-28 of the MCP authorization specification, the required mitigation is specified under the heading Authorization Response Validation.